**With several slow MCP requests running at once, how does the receiver know which one a progress update is about?**

It matches on `progressToken`. In the Model Context Protocol (MCP) spec 2026-07-28, every `notifications/progress` notification includes this required parameter, and its value is the progress token that was given in the initial request. The token associates the notification with the request that is proceeding. The sender of the update therefore echoes the token from that request and does not make up a new one. If the initial request supplied the token `"oivaizmir"`, its updates carry params such as:

```json
{
  "progressToken": "oivaizmir",
  "progress": 50
}
```